**If I concatenate all the deltas from a Managed Agents stream, do I have the full message? I'd like to save that string.**

Don't rely on it. In Claude Managed Agents (beta), `event_delta` events are best-effort incremental updates to an event that is still being streamed, and they may stop early. The complete content comes with the buffered event, the final event whose `id` equals the delta's `event_id`. Save that one and let it replace your preview text.

The `event_id` ties the preview together: it matches `event.id` on the corresponding `event_start` and the `id` of the buffered event. Note that a model request that ends early through an error or interrupt produces no buffered event, and its terminal `span.model_request_end` closes the preview.